The `bot_notification` payload, which Zoom Team Chat sends when a user messages a chatbot by slash command or direct message, has eight fields in the Zoom plugin's webhook guide (partner-built, in Anthropic's knowledge-work-plugins repository):

```javascript
{
  "event": "bot_notification",
  "payload": {
    "accountId": "...",
    "toJid": "channel@conference.xmpp.zoom.us",
    "robotJid": "bot@xmpp.zoom.us",
    "userJid": "user@xmpp.zoom.us",
    "cmd": "user's input text",
    "userName": "John Doe",
    "channelName": "Marketing",
    "timestamp": 1234567890
  }
}
```

Three of them are singled out as key fields. `cmd` holds the user's input after the slash command, `toJid` says where to send the response (a channel or a DM), and `accountId` is the account identifier.